Priya is building a settings screen for her company's internal writing assistant. She wants a dropdown that shows which Claude models her app can offer, and a detail view that opens when someone picks one of them.

The beta Models API of the Claude platform has one endpoint for each job. To fill the dropdown, she requests the list of available models:

```
GET /v1/models
```

For the detail view, she asks for one specific model by placing its identifier in the path:

```
GET /v1/models/{model_id}
```

The first call answers "what is available," and the second retrieves a single model once she knows which one she wants. Both are GET requests, and the only difference in their paths is the trailing `{model_id}` segment.